Several seconds of waiting can remain on a Claude API request even when almost the whole prompt is served from a cache. Most of that leftover time goes to producing the answer, as a Claude Cookbook tutorial explained on August 14, 2024 about its cached conversation with `claude-sonnet-4-5`. Output generation takes the same time with or without stored context, because input processing is the only stage that prompt caching speeds up.